**I assume I'll need to generate a Lovable API key before the Lovable plugin for Claude will work. Where does it go?**

There is no key to generate or paste in. The Lovable plugin for Claude bundles the official Lovable MCP server, the component that supplies the plugin's Lovable tools. That server is remote, and it handles authorization with OAuth 2.1. Because of the OAuth 2.1 setup, the plugin's marketplace listing says there are no API keys to configure. On top of the bundled server, the plugin adds its own commands for common workflows such as creating apps and publishing them.